Mariam leads a small engineering team, and a colleague has asked her about an add-on for Claude called chDB. Her first question is a simple one: does Anthropic list it anywhere, and does the listing carry any mark from Anthropic itself?

It does on both counts. chDB is a plugin with its own listing in Anthropic's Claude plugin marketplace, the part of claude.com that presents plugins. The listing is at claude.com/marketplace/plugins/chdb, and it marks the plugin "Anthropic verified".

To see this for herself, Mariam opens that address and looks for the words "Anthropic verified" by the name chDB. The same page has an entry labelled "Plugin source" with a "View source" link. She sends her colleague the address and notes that chDB appears in the Claude plugin marketplace with the "Anthropic verified" label.